A greenhouse operator's Java service turns sensor readings into daily grower notes. Its web framework brings in version 2.15.2 of the JSON library, and the developer hesitates to add Claude because she expects a version clash that would force a framework upgrade.

The Anthropic Java SDK relies on that same library, Jackson, to serialize requests into JSON and deserialize responses back into Java objects. Two version numbers matter, and they mean different things. The default dependency is Jackson 2.19.4. The compatibility floor is lower: any release from 2.13.4 upward is compatible. Her 2.15.2 sits above the floor, so matching 2.19.4 exactly isn't required.

```kotlin
implementation("com.anthropic:anthropic-java:3.27.0")
```

One caution applies. Older Jackson releases carry bugs that can affect the SDK, and it doesn't work around all of them, so upgrading Jackson is the expected remedy if she hits one.